The practice profile of Anthropic's commercial-legal plugin (claude-for-legal repository) carries an instruction for any skill that reviews or assesses a contract against the team's playbook. The skill first determines which side the company is on, which is usually obvious from whose paper it is. A counterparty buying the company's product makes the deal sales-side, and the company buying theirs makes it purchasing-side. If the side is not obvious, the skill asks. The instruction ends: "Never apply a sales-side position to a purchasing-side contract or vice versa."